**Building a parser for the Claude API's organization rate-limit listing. What shape does the JSON take?**

The beta endpoint `GET /v1/organizations/rate_limits` returns two top-level fields: `data` and `next_page`. `data` is an array of `BetaOrganizationRateLimit` entries, one for each rate-limit group. Every entry has five fields: `type`, which is always `"rate_limit"`, plus `id`, `group`, `limits` and `models`. A sample 200 response with placeholder values looks like this:

```json
{
  "data": [
    {
      "id": "id",
      "group": {
        "id": "id",
        "display_name": "display_name",
        "type": "model_group"
      },
      "limits": [
        {
          "type": "type",
          "value": 0
        }
      ],
      "models": [
        "string"
      ],
      "type": "rate_limit"
    }
  ],
  "next_page": "next_page"
}
```